Three hundred responses to a library's patron questionnaire have landed in a spreadsheet, and Priya, the branch manager, has a report due. She also maintains a planning sheet for summer events that keeps falling out of date. She would like to know whether a single tool suits both chores.

The Claude marketplace listing for the Google Sheets plugin names four uses. It says the plugin is useful for analyzing survey results, keeping trackers and planning sheets up to date, pulling numbers into reports, and asking questions about data in plain language. Priya's work matches these closely.

After connecting Google Sheets to Claude, she links to the questionnaire spreadsheet, because Claude works on the spreadsheets a user links to. She can ask in ordinary words what patrons said, have figures pulled for her report, and link the events sheet to have its cells updated.